**Claude keeps skipping my stock-price tool and answering on its own. The backend works. What should I look at first?**

Look at the tool's `description`. In Claude API tool use, Claude relies heavily on that text to understand when to call a tool and how to use it, so a short label gives it little to decide with. Write a detailed description that says when to call the tool as well as what it does, and describe each input property too:

```json
{
  "name": "get_stock_price",
  "description": "Get the latest price for a stock. Call this when the user asks about current share prices.",
  "input_schema": {
    "type": "object",
    "properties": {
      "ticker": {
        "type": "string",
        "description": "Ticker symbol of the stock to look up"
      }
    },
    "required": ["ticker"]
  }
}
```

Recent Opus models reach for tools more conservatively, and on those models trigger conditions in the description measurably raise how often Claude calls a tool when it should.